A banker covering software has validated his list, and every name was found, but he isn't sure all of them are worth a funding lookup. The funding-digest skill in the S&P Global plugin, part of Anthropic's anthropics/financial-services repository, sorts them by the `status` field that `get_info_from_identifiers` returns.

A company marked `"Operating"` is safe to query for funding rounds. One marked `"Operating Subsidiary"` exists but is owned by a parent and will return zero funding rounds, so it is not queried; the digest only notes it as context, for example "acquired by [Parent]". Any other status, such as closed or inactive, means the company is no longer operating. Historical data may exist for it, but there is no new activity. The skill has this triage done before the workflow proceeds.